**Q: Zoom Video SDK on Windows, raw screen share. How do I find out a frame's size?**

Ask the frame object. Each raw screen-share frame arrives in your delegate's `onRawDataFrameReceived` callback as a `YUVRawDataI420*`, and its dimensions come from `GetStreamWidth()` and `GetStreamHeight()`. The example in the Zoom plugin's screen-share guide (in the `anthropics/knowledge-work-plugins` repository) checks the pointer first and returns early when it is null, so the two getters are only called on a real frame:

```cpp
void onRawDataFrameReceived(YUVRawDataI420* data) override {
    if (!data) return;

    int width = data->GetStreamWidth();
    int height = data->GetStreamHeight();
}
```

This method belongs to a class derived from `IZoomVideoSDKRawDataPipeDelegate`, the interface that receives frames from a raw data pipe.